**Q: I read the MCP sampling security items as a list of recommendations. Is any of it actually mandatory?**

Yes. In MCP version `2026-07-28`, both the client and the server MUST handle sensitive data appropriately during Sampling, the flow where a server requests LLM generations through a client. Of the five general security items, that is the only MUST.

The other four are SHOULD-level: clients implementing user approval controls, both parties validating message content, clients respecting model preference hints, and clients implementing rate limiting.

When tools are used, servers face a further MUST: a reply to `stopReason: "toolUse"` has to answer each tool use with a matching tool result, in a user message containing only tool results. Sampling is deprecated as of `2026-07-28`, and new implementations SHOULD NOT adopt it.